A food delivery company locks down a staging-tools role so that it cannot change callback endpoints. The policy denies `aws-external-anthropic:Create*`, `Update*` and `Delete*`, layered over a broad allow. A test script under that role still manages to regenerate an endpoint's signing secret.

On Claude Platform on AWS, secret rotation uses the IAM action `RotateWebhookSecret`, which authorizes `POST /v1/webhooks/{id}/regenerate_signing_secret`. Its name starts with `Rotate`, so none of those three wildcards matches it, and rotation stays allowed.

To block every write route under `/v1/webhooks`, the deny statement lists four actions:

```text
aws-external-anthropic:CreateWebhook
aws-external-anthropic:UpdateWebhook
aws-external-anthropic:DeleteWebhook
aws-external-anthropic:RotateWebhookSecret
```